Prompt caching is a pricing matter, not a capacity matter, on the Claude API. When a prompt prefix is cached, its tokens still sit in the context window, the working memory that holds everything the model can reference while it responds. They count toward the window's limit exactly as uncached tokens do. What caching alters is the amount you pay for those tokens. For a conversation that regularly nears the limit, server-side compaction (in beta) is the feature to use.